`td-general` is one of six skills in the TouchDesigner plugin for Claude. It holds the core TouchDesigner conventions and the skill map, and it covers workflow phases, naming, paths, tool preferences and universal pitfalls. Its description also fixes its place in the loading order: "Load FIRST on any TouchDesigner task, before any other td- skill." The `td-` prefix is shared by all of the plugin's skills.